**Q: I never opted into message threads, so the Claude SDK's beta tool runner resends the full conversation each turn, correct?**

Not by default. The beta tool runner uses a message thread unless you turn it off. Message threads (Claude API beta `message-threads-2026-08-12`) hold the conversation on the server for a short time, and later requests send only new messages. To run without one, set the option when you create the runner:

- Python: `tool_runner(..., thread=False)`
- TypeScript: `toolRunner({ ..., thread: false })`
- C#: `ToolRunner(parameters, tools, thread: false)`
- Go: `BetaToolRunnerParams{DisableThread: true}`
- Java: `ToolRunnerCreateParams.builder().thread(false)`
- PHP: `toolRunner(..., thread: false)`
- Ruby: `tool_runner(..., thread: false)`

Go reverses the polarity: you set `DisableThread` to `true`, while the other six SDKs set `thread` to false.